# What happens to a refresh token after you use it in Linked billing

In Linked billing, part of the Claude Platform OAuth beta, each linked customer can have an OAuth access token that bills only that customer, plus a refresh token for obtaining new ones. The record tying the customer's Claude organization to one of your user profiles is called a connection.

Every refresh at `auth.claude.com` replaces the refresh token you submitted. If that replaced token shows up again, the outcome depends on timing and on how many times it has been resent.

The first repeat inside 30 seconds of the replacement is treated as recovery. You get a new pair of tokens, and the pair you never received is revoked. This exists so that a refresh whose answer went missing can be repeated.

Two kinds of repeat inside the window are refused with `invalid_grant` but leave the connection in place. One is a first repeat of a token that was less than 30 seconds old at the moment it was replaced. The other is any repeat after the first.

A repeat after 30 seconds also gets `invalid_grant`, and it ends the connection. All tokens are revoked, the customer appears as **Unlinked**, and nothing can bill them until they link again.

These rules shape how you retry. When a refresh meets a network drop after the request went out, or a `5xx` other than a `503` refusal (one with both a `retry-after` header and a top-level `"type": "error"`), it might have succeeded. Resend exactly once, immediately. The moment of replacement is invisible to you, so measure the 30 seconds from your first send and allow for travel time. Should the second request return new tokens, store them and use nothing else. Any other result, no answer, or a missed deadline means the token is not sent again.